**Q: For a newly added TRES Finance report, I'd expect the format value and variable types to come from the API itself rather than from recall. Is that how tres-report-create works?**

Yes. This skill in the TRES Finance plugin for Claude Code tells Claude to copy the `exportType` returned by `availableReportTypes` verbatim into `exportFormat`, and to declare each variable with the type that the `introspect` tool reports instead of relying on memory. The skill says this prevents the 400 "used in position expecting type X" failures. It lists the usual types to sanity-check: `outputFormat` is `ReportOutputFormat`, `currency` is `String`, `timestamp_*` variables are `DateTime`, and list filters are `[String]`.